**Setting server-wide defaults for MCP tools on a Bedrock agent**

Two settings can be applied to every tool of an MCP server at once: whether the tools start out enabled, and which permission policy covers them. For a Managed Agents agent on Amazon Bedrock managed with the Anthropic Terraform provider, neither has to be written. When they are, they go in the Boolean `enabled` and the object `permission_policy`, inside `tools.mcp_toolset.default_config` of the `anthropic_beta_bedrock_agent` resource. The server name shown is a placeholder.

```terraform
tools = [{
  mcp_toolset = {
    mcp_server_name = "example_server"
    default_config  = { permission_policy = { always_allow = {} } }
  }
}]
```